Two colleagues compare drafts from Anthropic's corporate-legal plugin. The paralegal's diligence memo carries a privilege header, while the procurement lead's memo is labeled as research notes. They want to know why the labels differ.

The difference comes from the role each gave in the plugin's cold-start interview, which asks who will use the plugin day to day. That answer feeds the work-product header, the label placed on every memo, consent, minutes draft and diligence memo. Lawyer outputs get the privilege header. Non-lawyer outputs get the "research notes, review with counsel" header.

The interview's first option, lawyer or legal professional, includes paralegals and legal ops working under attorney oversight, which accounts for the paralegal's header. Procurement appears under the second option, a non-lawyer with attorney access, which accounts for the other.